Invisible-character removal in Claude Code strips Unicode characters that a terminal draws as nothing, such as tag characters, bidirectional controls and zero-width spaces. It happens when you press Enter, before anything is sent, and its purpose is to keep copied text from carrying instructions you can't see. The cleanup covers the prompt itself and the contents of any collapsed pasted-text reference that the prompt includes. Two kinds of characters are kept: the joiners that Persian and Indic scripts write, and the selectors inside emoji sequences.